**Q: I'm new to this. When the user closes my Zoom Video SDK window on Windows, what has to happen, and in what order?**

Leave the session first, then clean up. The production checklist in the Zoom plugin's UI Integration Guide for the Zoom Video SDK on Windows says to call `LeaveSession` before `Cleanup` when the app closes. The samples put this work in the handler that runs when the form or window closes. In its cross-sample findings, the guide's review reported that all the Windows samples correctly implemented resource cleanup in their form or window closing handlers. For example, the WinForms sample called `LeaveSession` and `Cleanup` in `OnFormClosing`, and the WPF sample called them in `OnClosed`.